**From mismatch to approval for one trading day**

The head of operations at a brokerage oversees several kinds of assets. Each morning she wants yesterday's mismatches found, explained and passed to someone for approval, and she would prefer one tool that covers all three steps.

In the GL Reconciler plugin for Claude, the component named `gl-reconciler` is described as doing this. According to its marketplace listing, it reconciles the general ledger (the main books) to the subledger (the detailed records) across asset classes for a trade date. It finds breaks, which are the mismatches between the two, and it traces their root cause. It then routes the exception report for sign-off.

The listing says to use `gl-reconciler` for daily or month-end reconciliation runs. Her morning check fits the daily case, and the same component is meant for her team's month-end run.